**Five assumptions that fail once tools are async**

Developers who picture an agent making one call at a time bring habits that don't hold in Claude Managed Agents sessions with async tools (beta, header `managed-agents-2026-04-01`), where the agent calls its tools from scripts.

**"The session freezes until I answer."** An approval holds one call. The agent can continue, its other scripts can continue, and so can the other calls in the same script. The server can delay a call, but a possible delay is not a pause that you can build on.

**"Calls start in the order they were made."** A call that you allow can start while an earlier one is still waiting. Suppose a script requests a database backup and then a table drop, and both need confirmation. Allowing the drop first can start it before the backup has begun.

**"If I haven't allowed the call, its effect can't happen."** The agent can reach the waiting call's goal in another way before you respond. A pending confirmation on one tool says nothing about a different tool that leads to the same outcome.

**"A custom tool needs nothing extra from me."** For a custom tool, your client does the holding: keep the call there until you allow it.

**"The agent will know a real answer when it sees one."** While a call is open, the agent might mistake outside text, such as the body of an email that another tool returned, for that call's result. Its interpretation of a result shouldn't be the thing standing between a request and a risky step.